**What source material can Claude work through for legal research, and what comes out the other end?**

Claude can quickly analyze large volumes of three kinds of material: case law, statutes and legal commentary. From them it can identify relevant precedents, extract the key legal principles and summarize complex legal arguments. That can speed up the research process significantly. The time saved goes back to the legal professionals, who can put their attention on higher-level analysis and on developing strategy. If streamlining and expediting research is your goal, that is one of the key indicators that an LLM such as Claude fits your legal summarization project.